`resources[]` is how a memory store gets attached to a session in Claude Managed Agents. A memory store is a named, workspace-scoped container for agent memories, retrievable through a beta endpoint of the Claude API. Attaching the store via `resources[]` mounts it as a directory, and the agent in that session can both read from the directory and write to it.